**Extracting named values from claims is not available yet**

Claude API federation rules cannot yet pull named values out of JWT claims with CEL expressions. A parameter for the purpose exists and takes `{name: expr}` pairs, but filling it in makes the beta Create Federation Rule call fail with HTTP 400. Responses show the matching field as null in every case. The parameter is `attributes`, and because it is optional, a create request can simply omit it.